**PDF and Excel handling for a Claude Managed Agents agent: anything ready-made?**

Yes. Anthropic provides pre-built skills for common document tasks (PowerPoint, Excel, Word and PDF). A skill is a reusable, filesystem-based resource that the agent uses automatically when it's relevant to the task. Add one entry per skill to the agent's `skills` array when you create the agent, with `type` set to `"anthropic"`:

```json
[
  {"type": "anthropic", "skill_id": "pdf"},
  {"type": "anthropic", "skill_id": "xlsx"}
]
```

For these pre-built skills, `skill_id` is simply the skill's name. Besides `"pdf"` and `"xlsx"`, examples include `"docx"` for Word and `"pptx"` for PowerPoint. An optional `version` field is accepted too and defaults to `"latest"`. Agent creation is in beta under `managed-agents-2026-04-01`.